Zoom's OAuth 2.0 flow, as described in the authentication reference of the Zoom plugin in Anthropic's knowledge-work-plugins repository, is meant for apps that act on behalf of users. It has six steps:

```
1. User clicks "Connect with Zoom"
2. Redirect to Zoom authorization URL
3. User grants permission
4. Zoom redirects back with auth code
5. Exchange code for access token
6. Use token to call APIs
```

The auth code that Zoom returns in step 4 is traded for an access token, and that token is what the app uses for its API calls.